Bristol Myers Squibb (BMS) is one of the world's largest pharmaceutical companies. Over decades it has built one of the deepest scientific archives in its industry, covering research, clinical, manufacturing and commercial data. Anthropic's customer case study "Speeding up new medicine discovery" says BMS wanted to connect its people, systems and institutional knowledge so that data and expertise trapped in disconnected systems could be unlocked. That aim covered the entire value chain, from early drug discovery through manufacturing quality and commercial operations.